**Q: `sessions().resources().update(...)` in the Anthropic Java SDK: session ID first or resource ID first?**

The resource ID comes first. When you update a session resource in Claude Managed Agents (beta), such as a GitHub repository mounted into the session, the session ID travels inside the params object. That object is `ResourceUpdateParams`, from the package `com.anthropic.models.beta.sessions.resources`, and you set the session with `.sessionId(...)`:

```java
import com.anthropic.models.beta.sessions.resources.ResourceUpdateParams;

client.beta().sessions().resources().update(repoResourceId, ResourceUpdateParams.builder()
    .sessionId(session.id())
    .authorizationToken("ghp_your_new_github_token")
    .build());
```

This example rotates a repository's token, and `repoResourceId` is that repository's resource ID. Listing works differently: `client.beta().sessions().resources().list(session.id())` takes the session ID directly as its argument, and its results are where you can read the resource ID.